The client for a bus-fleet maintenance agent has accumulated a dozen booleans such as "asked", "approved" and "started", and they contradict one another. The developer wants the smallest state that still works.

Anthropic's TypeScript reference custom tool loop for Claude Managed Agents (beta) uses four structures:

```typescript
const seen = new Set<string>();
const calls = new Map<string, ToolCall>();
const states = new Map<string, string>();
const tasks = new Map<string, AbortController>();
```

`seen` holds the IDs of processed events. `calls` stores tool-call events by ID, from `agent.custom_tool_use`, `agent.tool_use` and `agent.mcp_tool_use`; `ToolCall` is the union of those three event types. `states` records each call's confirmation result, or `"closed"`. `tasks` keeps one `AbortController` per running step.

A new parts-order request has no entry in `states` yet. In that case the loop falls back to the `evaluated_permission` field on the call's own event:

```typescript
const state = states.get(call.id) ?? call.evaluated_permission;
```